Before each request, Lucia, an internal controls specialist, types out her matrix's column names and the headings her narratives must follow. It makes her prompts long, and the drafts still don't sound quite like her team's writing.

Claude Cowork can take the format from the working folder, which is the folder she has given Claude access to in the Claude desktop app. With her risk and control matrix (RCM) template and the prior-year narrative in that folder, for example `RCM-template.xlsx` and `prior-year-narrative-OTC.pdf`, the phrase "our standard format" in her prompt resolves to her actual columns and headings, and she pastes nothing in. To get closer on tone, Lucia drops an example she likes into the same folder, and Claude matches its structure and voice.